**Q: I'm using Anthropic's frontend-design plugin, and its README promises "bold aesthetic choices." So the skill wants every part of the page to be loud, right?**

No. The frontend-design skill, in Anthropic's claude-plugins-official repository, asks for concentrated boldness. Its wording is "Spend your boldness in one place." Claude is told to let a single element be the thing people remember and to keep whatever surrounds that element quiet and disciplined.

The instruction has a third part, about decoration: anything decorative that does not serve the brief should be cut. The brief here is the client's description of what is to be designed. On a landing page, for example, an unusual headline treatment could be the memorable element while the rest of the layout stays restrained.